**Q: I missed Code with Claude in London. When was it, and can I still see the talks?**

Yes, the talks can still be watched. Code with Claude London, an Anthropic event, was held in London on May 19, 2026. Once it had wrapped up, 24 recordings of its talks were made available on the event's page at claude.com/code-with-claude/london. The recordings are organized by track, so a viewer picks a track and then watches the talks in it. The page invites visitors to "Watch the recordings and catch everything you missed." Among the 24 are the opening keynote, other sessions given by Anthropic staff, and talks by speakers from Spotify and Base44.